Consider a disabled endpoint whose `url` matches that of an enabled one. Sending `"state": "enabled"` to it would leave two enabled endpoints sharing a URL, so the request returns a `409`. A create request or a `url` update with the same result is refused the same way. This conflict check is part of organization webhooks on the Claude API (beta), where each endpoint is a URL that receives events about your organization.